**Briefing for Partners: Claude Marketplace Listings and Linked Billing Support**

A company that builds on Claude has two distinct procedures to know about.

*Getting listed.* The partner submits its product, and Anthropic's team reviews it for eligibility. The products Anthropic lists on Claude Marketplace are Claude-powered and built for the needs of enterprise customers.

*Supporting linked billing.* Linked billing, now in beta, lets a customer pay for the Claude usage in a partner's product from the customer's own Claude Platform organization. To offer it, the partner reads the docs and then creates an OAuth app in the Claude Console. Anthropic reviews that app before it goes live, with one exception: the review does not apply when the partner's organization has invoiced billing.

*What the customer does.* The linking flow begins inside the partner's product, where the customer chooses to link its Claude organization. The customer then signs in to Claude, has the option of setting a monthly spend limit, and approves the link. Only a member with the Admin or Billing role can give that approval, and it is given once for the whole organization.

*What the customer controls.* After approval, the customer can adjust the spend limit or remove the link at any time. Both actions are taken on the Linked platforms page in the Claude Console.